A log-analysis agent told its user that a file contained no errors, which was wrong. The developer built it on Claude Managed Agents and needs to know what shell command ran and what it returned. His trace shows that `bash` was used and how long it took, but neither detail.

The trace is using Metadata only, the default content mode for OpenTelemetry tracing. The Full content mode adds content to spans, which are the individual steps of a trace. For API spans, he sets **Span content** to **Full content** when adding a destination in the Console.

With Full content on, the tool span, here `anthropic.tool_use bash`, carries two useful attributes. The arguments of the tool use are in `gen_ai.tool.call.arguments`, and the result is in `anthropic.tool_result.content`. Reading them together shows whether the command was wrong or the output was misread.